UK financial services rules, enforcement and warnings are best followed by email, since email alerts are the Financial Conduct Authority's supported channel. RSS was historically offered, and the address `https://www.fca.org.uk/news/rss.xml` should be verified before use. The Information Commissioner's Office (ICO) publishes its blog, its enforcement actions and its news as distinct RSS feeds, gathered at `https://ico.org.uk/global/rss-feeds/`. Both entries are in the Regulatory Source Catalog, dated May 2026, that Anthropic's regulatory-legal plugin (claude-for-legal) supplies to its reg-feed-watcher skill.